An older quiz-grading backend still runs with extended thinking, the deprecated thinking type in the Claude API. A new requirement says that each answer must be saved through a scoring tool, so an engineer changes the request to force that call. The API replies with a 400 error.

The conflict is in `tool_choice`, the setting that controls whether Claude calls a tool. The values `any` and `tool` force a call, and both return a 400 error when combined with extended thinking. The other two values, `auto` and `none`, work with extended thinking and with adaptive thinking alike.

While the backend stays on extended thinking, the engineer should set `tool_choice` to `auto` and state in the prompt when to call the scoring tool. Adaptive thinking accepts `any` and `tool`, except on models that don't support forced tool use, but the response then has no thinking block.